**Structured outputs as a typed extractor for free text**

Structured outputs make Claude's response follow a JSON schema, which lets a raw schema pull typed fields out of prose. Consider this input: "John Smith (john@example.com) is interested in our Enterprise plan and wants to schedule a demo for next Tuesday at 2pm." The schema requires three strings (`name`, `email`, `plan_interest`) and one boolean (`demo_requested`). Claude Opus 5.6 (`claude-opus-5-6`) returned values that PHP's `var_dump` shows after decoding:

```text
array(4) {
  ["name"]=>
  string(10) "John Smith"
  ["email"]=>
  string(16) "john@example.com"
  ["plan_interest"]=>
  string(10) "Enterprise"
  ["demo_requested"]=>
  bool(true)
}
```

The last field is a real boolean.